Omar runs a three-person startup and watches every dollar of API spend. He wants help restructuring his agents, but he needs to know when the assistant will pause for him and whether it could start a costly test run unannounced.

The single-agent-loop skill in Anthropic's single agent loop kit, which runs in Claude Code, stops at the same four points every time:

- after the audit of the subagents
- before any paid run
- after the baseline, the score of today's system
- after each change

Each stop is a short check-in with three parts: what it found, what it recommends, and one question for the user. When the stop comes before a paid run, the check-in also includes a token estimate, so Omar sees the expected usage before he agrees to the run.